**The sample raises on `429` and doesn't wait**

Rate-limited or refused refreshes aren't retried by Anthropic's Linked billing sample for the Claude Platform OAuth beta. A `429`, or a `503` refusal with `retry-after` and top-level `"type": "error"`, is reported as an error, and your code does the waiting and resending. Halting other customers' refreshes across all replicas after a lost refresh is likewise left to you. So is storage, as this Python stub shows:

```python
def load_tokens(connection_id: str) -> ConnectionTokens:
    """Reads the connection's newest tokens from your secret store."""
    raise NotImplementedError("Read the tokens from your secret store.")
```

Its counterpart, `save_tokens()`, needs your implementation too.